**Worked example: laying out a speaker view and gallery**

Suppose a Custom UI app on the Zoom Meeting SDK for Windows has a client area 1200 pixels wide and 800 pixels tall, with three gallery elements. The Zoom plugin's Custom UI example shows how such a window is divided.

Each gallery element was set up earlier as a normal element for one participant. It was created with `CreateVideoElement(&pNormElement, VideoRenderElement_NORMAL)`, cast to `INormalVideoRenderElement*`, tied to a person with `Subscribe(userId)`, set to `VideoRenderResolution_360p` through `SetResolution`, made visible with `Show()`, and positioned with `SetPos(r)`.

Layout is recomputed in response to `onLayoutNotification` and `WM_SIZE`. The container is resized to fill the window first, and the elements are positioned afterward:

```cpp
pVideoContainer->Resize(clientRect);

int activeHeight = (int)(totalHeight * 0.7);
RECT activeRect = { 0, 0, totalWidth, activeHeight };
pActiveElement->SetPos(activeRect);

int elemWidth = totalWidth / (int)galleryElements.size();
for (int i = 0; i < galleryElements.size(); i++) {
    RECT r = { i * elemWidth, activeHeight, (i+1) * elemWidth, totalHeight };
    galleryElements[i]->SetPos(r);
}
```

With these numbers, the active speaker takes the top 70%, so `activeHeight` is 560 and its rectangle is `{ 0, 0, 1200, 560 }`. The remaining 30%, from 560 down to 800, is shared equally. Dividing 1200 by three makes `elemWidth` 400, so the three tiles span 0 to 400, 400 to 800, and 800 to 1200 horizontally.

If `galleryElements` were empty, the example would skip the split and give the active speaker the entire window, `{ 0, 0, totalWidth, totalHeight }`, which here is `{ 0, 0, 1200, 800 }`.